Besides model-facing calls, SDK tracing records other requests that the Anthropic SDK sends, with file uploads as one example. These requests appear in OpenTelemetry traces when SDK tracing is active, whether it is the only option enabled or is paired with API tracing. A Claude setup that uses API tracing alone does not capture them.